**Q: Some of our machines got Claude Desktop 18.57950.0 and others 18.57950.1. Do both support the project coordinator, Live Artifacts and update-hold settings?**

Two of the three are shared, and one is not. The v18.57950.1 release (2026-12-08), together with 18.57950.0, added the MDM (device management) keys `autoUpdaterIdleRestartHours`, an integer for the auto-update hold while Claude is in front, and `liveArtifactsEnabled`, a boolean that allows Live Artifacts. The boolean `projectCoordinatorEnabled`, for the project coordinator, was new in 18.57950.1 and was not in 18.57950.0.

The JSON equivalents for a local file or Bootstrap are:

```json
{
  "autoUpdate": { "idleRestartHours": "<integer>" },
  "artifacts": { "liveEnabled": "<boolean>" },
  "workspace": { "projectCoordinatorEnabled": "<boolean>" }
}
```

Machines still on 18.57950.0 need an update to get the project coordinator key.